`ant apply --yes .` is the apply step for a CI pipeline that manages Claude API resources as files. It runs on the default branch after a merge, and the trailing `.` names the project directory. That argument matters: a bare `ant apply --yes` reconciles only the files already tracked in `claude-lock.json`, the lockfile that records the ID of the resource each file created, so a newly added file is skipped.

```bash
ant apply --yes .
```